Retrying on a different Claude model is an option when a classifier refuses a request made to Claude Fable 5.2. An agent built on `claude-fable-5-2` can, for example, handle the refusal and send the request to a second Claude model. The declined request is known as a classifier refusal, and the retry on another model is called a fallback.